**Q: Terraform shows `source = "github"` for our plugin marketplace. I figured we could still upload a Plugin or two by hand alongside the synced ones. Can't we?**

No. The `source` attribute of the Anthropic Terraform provider's `anthropic_beta_plugin_marketplace` data source says where a marketplace's Plugins come from. The values `github`, `gitlab` and `public_git` mean the Plugins are synchronized from the Git repository the owner connected, and nothing can be uploaded into such a marketplace. Uploaded Plugins belong to a marketplace whose `source` is `manual`.

The fifth value, `directory`, stands for Anthropic's own catalog, which this API does not list. A `source` value that the API does not yet name is returned as stored.